The usage meter of a beekeeping advice app shows almost no input for prompts that contain whole hive-management manuals. It reads a single field, `input_tokens`, and the developer suspects that the manuals are being dropped.

They are being sent. The app uses prompt caching in the Claude Messages API with four `cache_control` breakpoints, markers that each end a cached segment: tools, instructions, retrieved documents and the final user message. `input_tokens` counts only the tokens after the final cache breakpoint. With that breakpoint on the last user message, almost nothing follows it, so the field is near 0 on the first request and on later ones too.

The rest appears in two other `usage` fields. `cache_creation_input_tokens` holds tokens written to the cache, and `cache_read_input_tokens` holds tokens read from it. The meter should record these two fields alongside `input_tokens`.